On a whiteboard, the lead engineer for a theatre's box-office assistant lists everything she wants Claude to answer from. Seating notes come out of the theatre's own index before each chat. Answers to popular lookups are saved from earlier queries. Parking details arrive from an outside search provider. Her teammates also keep hand-written samples for trying prompts locally.

Every item on the list is text the app holds before it calls Claude, which is the case for top-level search results in the Messages API: `search_result` blocks placed straight in a user message. The four typical uses match her list:

- content pre-fetched from your search infrastructure
- results cached from previous queries
- content from external search services
- testing and development

Each block needs `type`, `source`, `title` and a text-only `content` array. Setting `citations.enabled` to `true` turns on attribution, and all search results in one request must share that setting.